**Preparing an Entra app for keyless Foundry access from Office**

Before users of Claude for Microsoft 365 can reach Microsoft Foundry with their own Entra ID tokens, three things must be done in the Entra app registration. It needs the delegated permission `user_impersonation` under Azure Cognitive Services, admin consent has to be granted, and the Office add-in's redirect URI has to be registered. The registration in question is the one that Claude Desktop uses for its in-app Foundry sign-in, known there as `inferenceFoundryClientId`.